Hannah builds software for a music school and hopes to capture the teacher's camera and the student's camera separately during a Zoom lesson. The March 2026 notes in the Zoom plugin's RTMS manual WebSocket example (anthropics/knowledge-work-plugins) set a limit: at that time RTMS supported only one individual participant video stream at a time, and a new subscription replaces the previous one. Asking for the student after the teacher switches the feed.

Receiving one participant's camera takes two steps. She uses `VIDEO_SINGLE_INDIVIDUAL_STREAM` in the video media handshake, then sends VIDEO_SUBSCRIPTION_REQ (`msg_type` 28) on the signaling WebSocket, the control connection. The answer is VIDEO_SUBSCRIPTION_RESP, 29.

```javascript
signalingWs.send(JSON.stringify({
  msg_type: 28, // VIDEO_SUBSCRIPTION_REQ
  user_id: userId,
  subscribe: true,
  timestamp: Date.now()
}));
```